**Token cost of Claude Code output styles**

An output style in Claude Code affects token use in two ways. Its instructions, which set Claude's role, tone, and format, add input tokens, although prompt caching lowers that cost after a session's first request. On the output side, the built-in Explanatory and Learning styles are designed to produce longer responses than Default, the state in which no style is selected, and those longer responses increase output tokens.